The quality bar in Claude API cost optimization is the project's eval, test suite, or outcome checks for its LLM calls. It makes a cost change judgeable: without one, savings cannot be told apart from regressions. The `/claude-api cost-optimize` workflow looks for it in Step 0. If none exists, the report says so prominently and the user is asked what outcome check they can provide.